# Questions about alternating Claude Fable 5.1 with an older model

A harness on the Claude API may send hard turns to Claude Fable 5.1 and easy turns to Claude Fable 5 or Claude Opus 5. Each `thinking` block has a `signature` recording the model that produced it, and a replayed block is used only when the current model reads that producer's blocks.

**Does the older model reject a history containing Claude Fable 5.1 thinking?**
No. Claude Fable 5 and Claude Opus 5 cannot read those blocks, so the API omits them from that one call and charges nothing for the omitted tokens. As of 2026-09-03 this was not a 400, whether `prefix_mismatch_behavior` was `"error"` or `"drop_block"`.

**How can the harness tell that it happened?**
With the preserved-thinking beta header on, every omitted block gets an entry:

```
{"type": "thinking_dropped", "reason": "model_binding_mismatch", "path": ...}
```

No diagnosis header accompanies it. That header belongs to the prefix check, which tests whether the conversation before a block was edited.

**Should the harness delete the unreadable blocks?**
It should keep them. The API never edits the client's `messages` array, and an intact history makes the return lossless: Claude Fable 5.1 again reads its blocks from before the switch, the older model's block, and the blocks it produces afterward. The same history sent back to the older model loses exactly the Claude Fable 5.1 blocks and keeps that model's own.

**What about reasoning that the older model wrote?**
Claude Fable 5.1 reads thinking from Claude Opus 5, Claude Fable 5 and other earlier models with no client change. Those blocks are kept and reach the model, they count toward input tokens, and `input_transformations` comes back as `[]`.